Tool confirmations, sent as `user.tool_confirmation` events, go one per request to a self-hosted Claude Managed Agents server. A request that pairs one with another confirmation, a message, or a tool result gets a `400` error. With three tool calls awaiting approval, for example, the client makes three requests. The limit doesn't apply to sessions with async tools.